Every log line from a warehouse-inventory service is supposed to pass through pino. One plain-text notice keeps appearing on the console anyway, saying that the Claude model in use is deprecated. The developer tried silencing the Anthropic TypeScript SDK completely, and the notice stayed:

```typescript
import pino from "pino";

const logger = pino({ level: "debug" });

const client = new Anthropic({
  logger: logger.child({ name: "Anthropic" }),
  logLevel: "off"
});
```

The configuration is valid, and the behavior is normal. Deprecation warnings can appear at any log level, including `'off'`, which otherwise shows no log messages. For its warnings about a deprecated model or a deprecated `thinking` setting, the SDK uses `console.warn`, even when a custom logger is set.

Neither `logLevel` nor `logger` controls these notices, so the developer should expect them on the console and not in pino's output.